# A designer and an engineer talk through the Claude sign-in screens

*The two are planning a web app's login page with Sign in with Claude, which is in beta.*

**Designer:** What happens on screen once someone clicks our Claude button?

**Engineer:** Our back end replies to the click with a 302 redirect, and the browser lands on `https://auth.claude.com/oauth/authorize`. That's the authorization endpoint. The person signs in to Claude there and approves our app.

**Designer:** What are they approving?

**Engineer:** The scopes we request, meaning the pieces of information we ask for. With `openid email` we get their identity and email address, and the approval page shows two lines: **Confirm your identity** and **Share your email address**.

**Designer:** My mockup greets people by name.

**Engineer:** Then I add a third scope, `profile`. The name doesn't come with the first two.

**Designer:** Should our help text explain how to pick an organization?

**Engineer:** No. For `openid`, `email`, and `profile`, the approval page doesn't ask for one.

**Designer:** And after approval?

**Engineer:** `auth.claude.com` redirects the browser back with a code, `state`, and `iss`, and the browser delivers that callback to us. The browser's part in the exchange ends there.

**Designer:** So the rest is invisible?

**Engineer:** Yes, it's server work. We check `state` and `iss`, then send `auth.claude.com` the code plus the code verifier, a random value we created at the click. It replies with an ID token. We validate that token and either create an account or link an existing one.